**Q: When my Claude Managed Agents session calls `bash` or writes a file, whose machine is that on? I assumed Anthropic always executes the built-in tools.**

That assumption holds for only one environment type. With a `cloud` environment, Anthropic runs the prebuilt tools from `agent_toolset_20260401` on the session's container.

A `self_hosted` environment moves that job to you. Your own worker supplies the file and bash tools and runs them, so a shell command or a file write is carried out by your worker and not by Anthropic.

The two web tools in the toolset, `web_search` and `web_fetch`, are the exception: Anthropic's servers run them in either kind of environment.